"Looks fine to me" is all a bike shop owner says when a developer asks for feedback on automatic scores. The shop's app uses Claude to explain repair estimates to customers, and the developer needs a more useful answer before relying on those scores.

Claude Platform's build-eval workflow replaces the open question with a sign-off test for the grading method. The owner opens each graded pilot case, meaning each example in a small trial batch, and answers three questions:

1. Would you have scored any of these differently?
2. Is there something you care about that this isn't measuring?
3. Is it penalizing something that you don't actually mind?

The questions target separate faults: a wrong grade, a blind spot and a needless penalty. The owner might notice that nothing checks whether labor time is explained, or that casual wording loses points even though the shop likes it.